For a company anniversary slideshow, a garden center chain wants to honor the employees who signed up for Claude courses first. The developer's bare request returns a short list of the newest sign-ups, which is the wrong end of the history.

That is the default behavior of the Admin API's list of Claude Academy enrollments. Called without parameters, `GET /v1/organizations/academy/enrollments` sorts by `created_at`, the time of first enrollment, in descending order and puts 20 enrollments on a page. All parameters are optional, and three control this: `order` takes `desc` or `asc`, `order_by` takes `created_at` or `updated_at`, and `limit` takes a number from 1 to 1,000. The fifty earliest enrollments come from this request:

```text
GET /v1/organizations/academy/enrollments?order=asc&limit=50
```

No `order_by` is needed, because `created_at` is already the default sort field.